SDK tracing on Microsoft Foundry, Amazon Bedrock, Amazon Bedrock (bedrock-runtime), and Claude Models on Google Cloud (Google managed) is available for one API: the Messages API. Within that API, every Claude model is supported, so the Anthropic SDK can emit OpenTelemetry spans for the requests that it sends. Managed Agents is not listed as supported for SDK tracing on any of these four platforms.